Limiting which members can use Jira, Slack, Google Drive, or particular tools on those connected services is a separate job from limiting Claude's built-in features, which capabilities handle. On Claude Enterprise plans, it is done in the role editor, on the Connectors tab that sits beside Capabilities and Permissions. The settings there are called connector permissions, and they affect no one except members with the "Custom" role.